Interleaving is the timing method for an effort sweep on the Claude API. The sweep runs an eval, a set of scored test tasks, at each effort level under comparison. To measure seconds, the levels alternate in time, for example level A, level B, level A, level B, instead of finishing every run at A before starting B. Seconds vary with traffic load, time of day and the network, so back-to-back blocks can see different conditions.